After Claude refuses a request and your code retries on a different model with the refusal's `fallback_credit_token`, you may want to confirm that the retry was billed at the reduced cost. The confirmation comes back with the retry itself, inside its `usage` object. Look there for `"fallback_credit": { "status": { "type": "redeemed" } }`. The path to read is `usage.fallback_credit`, part of the Messages API's fallback credit beta, whose `fallback-credit-2026-07-01` header goes on both the first request and the retry.